Slack Connect support came to Claude Tag in the Claude Code 2.1.300 changelog. Slack Connect channels are channels shared with another organization, and an Owner or Claude Tag admin can let Claude in Slack answer in them. The option is off by default. Access bundles that an admin attached to a Slack channel keep applying once the channel becomes a Slack Connect channel, so there is no need to remove and re-attach them.